A data engineer at a language school wants every finished lesson transcript to land in the school's search index without someone checking job status by hand. The Zoom plugin's `scribe` skill, a reference for Zoom AI Services Scribe in the anthropics/knowledge-work-plugins repository, lists this shape as one of its scenarios: a webhook-driven ETL (extract, transform, load) pipeline that writes transcripts to your own database or search index. It fits because Scribe batch jobs support webhook-driven status updates, so the pipeline can receive notifications in place of polling job or file status. The engineer submits a batch job, waits for the webhook, then persists and post-processes the transcript JSON into the index. The skill links an example at `examples/batch-webhook-pipeline.md` and points to the plugin's `webhooks` skill for hardening webhook verification.